**The `text` field returned by `command.run` in Claude Code mods**

`text` is the field that a Claude Code mod's `command.run` hook returns to produce output for a slash command. It prints in the transcript after the plugin's name, and Claude reads it too, unless the mod hides it from Claude with `isTextDisplayOnly: true` (v2.1.326 or later, from a hook that doesn't call `next`, for a command registered without `immediate`). A hook that returns `{}` prints nothing, which suits a command whose only job is to open a pane. A JavaScript hook with output:

```javascript
on('command.run', { command: 'standup' }, async ($, e) => {
  return { text: 'Summary for the last ' + (e.args || '1') + ' day(s): ...' }
})
```